The Twilio plugin for Claude covers a large API surface. Its Claude marketplace listing states that, when a user asks how to do something with Twilio, Claude finds three things: the right API, the parameters and code samples. The listing gives the scope of that search as "1,800+ endpoints." The plugin draws on Twilio's docs and API specs and can be used in Claude and Claude Code.